The local validation step of the Claude Java SDK runs without sending a request, and it has a limit when it comes to constraints. For a structured outputs schema derived from a class, it confirms that no unsupported constraint keyword appears. It doesn't examine the values assigned to those keywords. Take a Swagger annotation such as `@Schema(format = "date")`: if you swap `"date"` for a format that structured outputs doesn't support, the schema might still pass locally, and the API might then return a remote error.